**We're on Salesforce Government Cloud. Same Claude Desktop setup steps as everyone else?**

Check one thing before you begin. Claude Desktop reaches Salesforce records through the Salesforce plugin and an MCP server that Salesforce hosts, so the setup depends on that hosted server. If your org runs on Salesforce Government Cloud, ask Salesforce whether its hosted MCP servers are available there. Salesforce is the party to confirm this with, and the time to ask is before the setup starts, which means before registering Claude Desktop as an agent in the org or adding the marketplace and server entries.